**Troubleshooting: a Skills notebook cell seems stuck**

**Symptom.** A Jupyter cell that calls `client.beta.messages.create()` in the Anthropic Python SDK with a Skill (a package of instructions and code such as `xlsx`, `pptx` or `pdf`, used through the beta Claude API) shows `[*]` or "Executing..." for a minute or more.

**Likely cause.** This delay is normal. In the workflow shown with `claude-sonnet-4-6`, Claude receives the request with the skill loaded, runs code to create the document, and returns a response containing a `file_id`. Code execution and file creation both take time, typically 40 seconds to 2 minutes.

**Compare against observed times.** The Claude Cookbook Skills tutorial of October 14, 2025 recorded these durations:

- A simple PDF: about 40-60 seconds.
- A simple PowerPoint presentation of 2 slides with charts: about 1-2 minutes.
- An Excel workbook with charts and formatting: about 2 minutes.

Very complex documents may exceed these times.

**What to do.**

1. Leave the cell running. Do not interrupt it; let it complete fully.
2. If the setup has never been verified, begin with a minimal prompt, then add features one increment at a time.
3. Confirm that the request declares the code execution tool, which is mandatory whenever Skills are used:

```python
tools=[{"type": "code_execution_20250825", "name": "code_execution"}]
```

**Related symptom: the cell finished but no file appeared locally.** The response supplies a `file_id` for the created document. Fetching the document to your machine is your step, done with the Files API.